**Comparison: whose permissions apply when someone asks Claude Tag to act**

Noah Zweben, a member of technical staff on Anthropic's Claude Code team, wrote the article "Agent identity in Claude Tag: a new access model for autonomous, team-wide AI." It sets out three ways of deciding what Claude may do, one of them still a plan when the article appeared.

**Acting as the user.** In single-player AI, where one person chats with one assistant, the assistant works with that person's own access. The article says this breaks down once several people steer Claude in a shared channel.

**Agent identity in Claude Tag channels.** Claude holds its own accounts, set up by an admin, and the channel's profile decides what it can reach. A member who lacks direct access to a repository can still have Claude read it, provided the profile grants that access. Anthropic's position is that the move to multiplayer AI, as in Claude Tag, makes long-running team work possible, and that agent identity gives Claude tool access wide enough to be useful while staying scoped enough to be secure at enterprise scale.

**The planned identity-aware overlay.** For organizations with more complex clearance structures, Anthropic said it planned to add checks at the level of the individual user on top of the agent's scope. Both the channel's profile and the requesting user's own permissions would have to allow an action before Claude takes it. The article described this overlay as a future addition.